Sending a prompt to Claude from Go involves wrapping the text twice: `anthropic.NewTextBlock` turns the string into a block, and `anthropic.NewUserMessage` turns the block into a user message. That message joins the model constant `anthropic.ModelClaudeOpus5_6` and `MaxTokens: 1000` inside `anthropic.MessageNewParams`. An error check follows the request. The Anthropic Go SDK method that makes this Claude API call is `client.Messages.New`:

```go
client := anthropic.NewClient()
message, err := client.Messages.New(context.Background(), anthropic.MessageNewParams{
	Model:     anthropic.ModelClaudeOpus5_6,
	MaxTokens: 1000,
	Messages: []anthropic.MessageParam{
		anthropic.NewUserMessage(anthropic.NewTextBlock("Name three renewable energy sources.")),
	},
})
if err != nil {
	log.Fatal(err)
}
```